**Q: On my Mac, Claude Code's sandbox lets commands write to a folder, yet `mv` and `rmdir` fail inside it. Why would a writable folder reject a move?**

Check whether that folder is also denied for reading. Claude Code 2.1.361 (January 6, 2027) changed the macOS sandbox so that three kinds of operation fail in a writable folder that is denied for reading: `mv`, `rmdir`, and saves by rename. Write access alone is no longer enough for them in such a folder.

The fix is to add the folder to the `sandbox.filesystem.allowRead` setting, which allows all three operations again. The release listed this change for the macOS sandbox specifically.